# Worked example: a workspace that exists twice, almost

An engineer manages Claude Platform resources with the Anthropic Terraform provider (`anthropics/anthropic`). During `terraform apply`, the connection drops while the provider is creating `anthropic_workspace.research`, and the run ends with an error.

**Step 1: resist running the apply again.** The provider skips retries for most creates that end in a dropped connection or a server error, since a second attempt could produce a duplicate. That leaves an open question: the workspace may have been created even though Terraform state, Terraform's record of what it manages, has no entry for it. An apply that gets interrupted can leave the same gap.

**Step 2: look for the object.** The engineer checks and finds the workspace, with ID `wrkspc_01AbCdEf23GhIj`.

**Step 3: bring it into state.** An `import` block links the existing object to its address:

```hcl
import {
  to = anthropic_workspace.research
  id = "wrkspc_01AbCdEf23GhIj"
}
```

`terraform plan` checks the result, and `terraform apply` completes the import. Without this step, the following apply could have created a second workspace or failed.

**Step 4: record the traffic.** To see each request and response, the engineer runs the apply with debug logging:

```bash
TF_LOG_PROVIDER=DEBUG terraform apply 2> provider.log
```

**Step 5: read the log before sending it.** A teammate asks for `provider.log`. Within the logged API requests and responses, the provider has redacted its own credentials along with each field that its schema marks as sensitive. Redaction stops there. A secret could be sitting in some other field or inside an error message, so the engineer reads through the file first and only then shares it.